**`refreshBefore` as the basis of the refresh loop**

`refreshBefore`, returned by `events/subscribe` in the MCP Events Extension proposal (SEP-3415, 2026-10-05), is the value from which a client schedules the refresh loop that keeps its webhook subscription alive. The server may have clamped the client's `ttlMs` suggestion up or down, and the returned value reveals that. A clamped grant is not an error. The proposal defines no rejection path for TTL values, so the client reads what was granted and times its next `events/subscribe` call accordingly.